Shoppers at a hardware chain ask a kiosk which anchor suits a plaster wall. The backend searches the chain's product guides, hands the matches to Claude on Amazon Bedrock, and shows the answer. A design note from mid-2025 says the matches are pasted in as plain text because the team avoids any feature that needs a beta header, the extra request header that switches on a beta feature.

That reason lapsed for one relevant feature. As of November 21, 2025, search result content blocks, the content block type for passing search results to Claude, were available on Amazon Bedrock with no beta header required. The kiosk's backend can send its product guide matches as search result content blocks through Bedrock and stay within the team's rule, since the requests carry no beta header for it.